**Why malformed JSON doesn't reach the developer**

Code that consumes an agent's JSON depends on that JSON being well formed and fitting the expected shape. If a model response fails to fit the schema the developer defined, the Claude Agent SDK catches the mismatch and instructs the model to try again. Malformed JSON is therefore never handed back to the developer. This validate-and-retry behavior belongs to the SDK's structured outputs feature, which replaces free text with schema-validated JSON.